zoomapps-serverless-vuejs is a Zoom sample repository, located at https://github.com/zoom/zoomapps-serverless-vuejs, that shows a Firebase pattern for a Zoom App. The Zoom plugin's `zoom-apps-sdk` skill recommends it for serverless deployment. The skill lists it as the second step, after its own Quick Start example (`examples/quick-start.md`), which it says to read first in order to understand the base pattern.